After a brainstorming session, a DevOps consultant has nine situations in which her Claude Code agent could be useful. A colleague's agent lists just one. They disagree about which file is closer to right.

By the numbers in "Agent Triggering: Best Practices", the triggering guide of the agent-development skill in Anthropic's plugin-dev plugin, both files are out of range. For the scenarios in an agent's "When to invoke" section, the minimum is 2, usually one explicit request plus one proactive trigger, where the assistant invokes the agent unasked after relevant work. The recommended count is 3-4: explicit, proactive, and one implicit or edge case. The maximum is 5, because more than that bloats the body without adding routing signal. She needs to cut at least four scenarios, and her colleague needs to add at least one.